**Specification: retry behavior after a refused Claude Tag repository update**

*Scope.* This specification covers a client of Update Bundle Repositories in the Claude Tag API (beta, Claude Enterprise organizations only). The call replaces a Bundle's write access list, read-only list, or both.

*R1. Assume nothing was saved.* A single refused entry causes the API to store none of the request.

*R2. Fix overlaps instead of resending them.* The API refuses these combinations:

- `owner/*` beside a repository of that owner in the write access list
- a read-only entry that the write access list in the same request covers
- with only one list sent, an added entry that covers a repository held in the other list

A move between lists therefore carries both lists.

*R3. Branch on the error for a former GitHub name.*

| What changed | Error |
| --- | --- |
| Repository renamed | `400`, `repository_renamed` |
| Repository transferred to another connected GitHub organization | Can be the same error |
| GitHub organization renamed, former `owner/*` sent | `repository_not_available` |

For `repository_renamed`, look up each former name in `error.details.current_names`, correct the list, and send it again.

*R4. Substitute the name; do not append it.* Suppose the Bundle's `acme/api` is now `acme/api-v1` and a different repository has become `acme/api`. Sending `["acme/api"]` as the write access list returns `repository_renamed`, mapping `acme/api` to `acme/api-v1`. A retry with `["acme/api-v1"]` changes nothing. A retry with `["acme/api", "acme/api-v1"]` grants both repositories. That form is right only when both are wanted, or as the first of two steps: following it with `["acme/api"]` leaves only the repository that took the name.

*R5. Success does not prove that a saved name is still correct.* The refusal of former names has exceptions when something else has taken the name, and an accepted former name can grant access to a different repository.